**Q: How can a server trust an MCP client it has never seen?**

With Client ID Metadata Documents, the client's identifier is an HTTPS URL that serves a JSON description of the client, and that gives the server something to evaluate. SEP-991, the Model Context Protocol (MCP) proposal created 2025-07-07, lists three grounds for trusting an unfamiliar client. One is the HTTPS domain that hosts the metadata. Another is the content of the metadata itself. The third is domain reputation and security policies. A server can therefore reach a decision about a first-time client without any earlier coordination with its developer. Since SEP-991 is a Final proposal kept as a historical record, the current MCP specification and changelog give the authoritative requirements.